**Q: Our sales-assisted Claude Enterprise contract starts on a Tuesday, and we're coming from a Team plan. Should I tell staff it'll be ready first thing Tuesday morning?**

Wednesday morning is the safer announcement. In a Team to sales-assisted Enterprise migration, once the agreement is countersigned, your organization gets provisioned on the contracted start date, but activation may not finish until later in that day. Scheduling the internal rollout for the next business morning keeps it from disrupting people in the middle of a workday. Also settle the timing early: agree on a go-live time with your Anthropic account executive before the contract is countersigned, not after.